**Code review: batch builder for the Message Batches API (Python SDK, beta namespace)**

The change under review submits an image request and a conversation follow-up to `claude-sonnet-5-5` as one Message Batch, a set of Messages requests processed asynchronously.

```python
import base64
import anthropic

client = anthropic.Anthropic()
MODEL_NAME = "claude-sonnet-5-5"

def encode_image(image_path):
    with open(image_path, "rb") as image_file:
        binary_data = image_file.read()
    return base64.b64encode(binary_data).decode("utf-8")

def submit(image_path):
    batch_requests = [
        {"custom_id": "image-analysis",
         "params": {"model": MODEL_NAME, "max_tokens": 1024,
                    "messages": [{"role": "user", "content": [
                        {"type": "image",
                         "source": {"type": "base64", "media_type": "image/jpeg",
                                    "data": encode_image(image_path)}},
                        {"type": "text", "text": "Describe this mountain landscape."},
                    ]}]}},
        {"custom_id": "multi-turn",
         "params": {"model": MODEL_NAME, "max_tokens": 1024,
                    "messages": [
                        {"role": "user", "content": "What is DNA?"},
                        {"role": "assistant", "content": "DNA is like a blueprint for living things..."},
                        {"role": "user", "content": "How is DNA copied?"},
                    ]}},
    ]
    try:
        response = client.beta.messages.batches.create(requests=batch_requests)
        return response.id
    except Exception as e:
        print(f"Error creating batch: {e}")
        return None
```

**Encoding: approved.** The helper opens the file in binary mode with `"rb"`, reads the bytes, passes them to `base64.b64encode`, and turns the encoded bytes into a string with `.decode("utf-8")`.

**Image block: approved.** The picture travels inside the user message in `params`. Its `source` declares `"type": "base64"`, the media type `image/jpeg` and the encoded `data`. A text block with the question comes after it.

**Conversation: approved.** All three turns belong to a single request. The earlier exchange appears in `messages` under the `user` and `assistant` roles, and the list finishes with the new user question.

**Error handling: approved, with a note for callers.** The `try`/`except` around `create` matches the Claude Cookbook example of October 8, 2024: the batch ID on success, and a printed error plus `None` on failure. Whoever calls `submit` has to expect either return value.